After wiring up a firmware build assistant, an engineer wants proof that the agent's shell commands execute on his build box and not somewhere in Anthropic's cloud. He uses a self-hosted sandbox in Claude Managed Agents (beta), where a worker process on his own host runs each tool call locally.

A short test settles it. He sends the session this task: `Write the output of "uname -a" to hello.txt in your working directory.` Then he reads the file on the worker host, in the directory that he passed to `ant beta:worker poll --workdir`:

```bash
# Linux, with --workdir /workspace
cat /workspace/hello.txt

# macOS, with --workdir ~/workspace
cat ~/workspace/hello.txt
```

If the file describes the kernel of his own machine, the agent's tool calls ran on that machine.